Before upgrading a solar panel layout advisor from Claude Opus 5 to Claude Opus 5.6, its developer plans a side-by-side trial: same roof measurements, same prompt, same Go code, different model. The comparison is less even than it looks, because the code never says how deeply Claude should think.

That depth is governed by effort, and its default differs between the models. Claude Opus 5 defaults to `high`. Claude Opus 5.5, Claude Opus 5.6 and Claude Sonnet 5.6 default to `medium`. A request with no effort setting therefore drops from `high` to `medium` when it moves to one of the newer three.

The Anthropic Go SDK sets the value with `Effort` under `OutputConfig`. To compare at the same level, the developer sets it to `high` explicitly for both models. Thinking is always on for Claude Opus 5.6, so `Thinking` can stay unset there.